**Q: I always assumed one Claude turn equals one API request. A coworker says that's no longer strictly true. What's she talking about?**

She means Resumable Messages, a beta feature of the Claude Messages API under which a single turn can span several requests. Enabling it on a request also changes how you respond to `stop_reason`, the field that reports why generation stopped.

On such a request, five values follow the Resumable Messages procedure in place of the usual stop-reason steps and code samples:

- `max_tokens`
- `tool_use`
- `pause_turn`
- `refusal`
- `model_context_window_exceeded`

A handler written for ordinary requests, such as one that answers `pause_turn` by sending the assistant content back, should give way to the Resumable Messages steps whenever the request has the feature turned on.